**MCP Inspector recipes**

The MCP Inspector, the reference developer tool for testing and debugging Model Context Protocol (MCP) servers, has documented recipes for four tasks: importing client configs, reviewing MCP Apps, using Docker, and network hosting. MCP Apps is one of the official extensions that the Inspector supports beyond the base protocol, and it is rendered in the web client, the browser interface that `npx @modelcontextprotocol/inspector` starts by default.